**Organization-wide tool permissions as a partial fallback (Enterprise Admin Console)**

**Organization plugin settings** hold tool permissions, both organization-wide and in per-group permission policies. When a Claude Desktop 3P user gets plugin marketplaces from several policies, and one of those policies doesn't set **Organization plugin settings**, the organization-wide permissions also apply. Their reach is limited to servers for which none of the user's policies sets permissions. A server that any of the user's policies covers doesn't take the organization-wide values.